A bookshop owner is opening a second location and wants her Evernote structure to match. That means a new area for the branch, notebooks for orders and events, a better name for an old notebook, and labels for genres. She asks which of these structural changes are available when working through Claude.

The Evernote plugin in the Claude marketplace lists tools for all three kinds of structure. For notebooks there are `create_notebook`, `rename_notebook` and `move_notebook`. For Spaces there are `create_space` and `get_space`, and for tags there are `create_tag` and `edit_tag`. The listing groups much of this work under keeping an account organized. It says that the Evernote MCP server, which connects an Evernote account to AI tools, can create notebooks and Spaces as work grows, add and remove tags, and rename and re-parent tags.